The standard I/O transport in the Model Context Protocol (MCP) works only when the MCP client and the MCP server run on the same machine. The streamable HTTP transport removes that requirement by letting clients reach servers over HTTP connections. Because a server on streamable HTTP can be hosted remotely, it can be a public MCP server that anyone can access.